Deloitte's standard for a model's business analysis consists of three questions. Are the calculations right? Is it clear what the evidence shows and what the model assumed? Does the analysis support the recommendation? The tasks involve analyzing a business problem and recommending what to do. Claude Opus 5.5 met this standard at low effort, the setting that limits how much a model reasons and checks before answering, on many of the tasks that Deloitte tested.